# Worked example: deciding when a research agent should compact

An agent on the Claude API is compiling a long report and uses server-side compaction, a beta feature (header `compact-2026-09-04`) that swaps old messages for a summary written by Claude. The developer's part is to check the conversation's size after every response, ask for a summary as it nears the context window, and put that summary in place of the old messages.

For this example the developer has chosen a limit of 100,000 tokens. The number is illustrative. What matters is that the limit sits well below the context window, since Claude must read the whole conversation in order to summarize it.

After each response, the agent adds two values from the response's `usage` field:

| Response | `input_tokens` | `output_tokens` | Total | Action |
|---|---|---|---|---|
| A | 91,000 | 2,000 | 93,000 | Continue |
| B | 99,500 | 1,800 | 101,300 | Ask for a summary |

The total approximates the size of the next request, which repeats the last request and adds Claude's reply.

Response B passes the limit, so the agent sends its summary request. That request comes back with a `stop_reason` of `"max_tokens"`, meaning the summary was cut off. The agent repeats the request with a larger `max_tokens`. This time `stop_reason` is `"compaction"`, so the agent uses the returned compaction block, which holds the summary, to replace its history.

Had `stop_reason` been anything other than those two values, the agent would have left the conversation untouched and asked for a summary again after the next response.